**Q: I assumed the audit skill in the Lucid plugin for Claude only draws network topology. Is that all it does?**

Network topology is one of several subjects it covers. The skill, `lucid-audit-artifacts`, creates evidence-based Lucid diagrams and supporting views in response to an audit or compliance documentation request. Alongside network topology, the plugin's Claude marketplace listing names scope boundaries, protected-data flows, controls and ownership among the things those diagrams and views can show. The skill is one of six included in the Lucid plugin, which works with Lucidchart and Lucidspark.